**My transcript viewer labels every `user` message "Employee". A teammate says that's wrong for Claude Tag. Who's right?**

Your teammate. In a Compliance API remote session transcript (Claude Enterprise), the `user` role doesn't establish that a person wrote the message.

Claude Tag sessions can receive messages from other Claude sessions and Slack posts from other bots, outside a person's turn. Most of these come back as `user` messages with a `delivery` object, which says how the message arrived and, where recorded, who sent it. Showing that object would improve your viewer.

Its absence still doesn't justify the label. A post that an app makes through a person's Slack account can appear as a `user` message with no `delivery`, and so can Claude's answer from that person's own session. A neutral label such as the role name is more accurate.